`event.delta.type` tells apart the kinds of incremental content within a `content_block_delta` event from the streaming beta tool runner in the Claude TypeScript SDK. A `text_delta` holds answer text in `event.delta.text`. An `input_json_delta` holds a fragment of tool arguments in `event.delta.partial_json`, and those fragments arrive immediately when the tool sets `eager_input_streaming: true`. Switching on the field displays both live.

```typescript
for await (const event of messageStream) {
  if (event.type === "content_block_delta") {
    switch (event.delta.type) {
      case "text_delta":
        process.stdout.write(event.delta.text);
        break;
      case "input_json_delta":
        process.stdout.write(event.delta.partial_json);
        break;
    }
  }
}
```